A consultant has been hired to move a logistics firm's decades-old codebase onto a modern stack. The job needs careful reasoning over many steps, but he does not want a long run to burn through far more tokens than it needs.

Anthropic's recommendation for Claude Opus 4.7 in Claude Code is the xhigh effort level, which sits between high and max and is the default. Anthropic calls it the best setting for most coding and agentic uses and recommends it especially for intelligence-sensitive tasks, naming three: designing APIs and schemas, migrating legacy code, and reviewing large codebases. The consultant's migration is one of them.

The reason to pick xhigh over max, according to Anthropic, is that xhigh has strong autonomy and intelligence without the runaway token usage that max can produce on long agentic runs. He can leave the default in place for the migration.